**Q: Python, Claude Agent SDK, `output_format` with a JSON schema. How should I check the result?**

Put the `async for` loop inside `try/except`, because a single-shot `query()` raises after yielding an error result. For each `ResultMessage`, accept the data only when all three conditions hold: the subtype is `"success"`, `is_error` is false, and `structured_output` has a value. An `elif` catches `"error_max_structured_output_retries"`, and the `else` covers any other error or a missing structured output.

```python
import asyncio
from claude_agent_sdk import query, ClaudeAgentOptions, ResultMessage

schema = {
    "type": "object",
    "properties": {"name": {"type": "string"}, "email": {"type": "string"}},
    "required": ["name"],
}


async def main():
    try:
        async for message in query(
            prompt="Extract contact info from the document",
            options=ClaudeAgentOptions(
                output_format={"type": "json_schema", "schema": schema}
            ),
        ):
            if isinstance(message, ResultMessage):
                if (
                    message.subtype == "success"
                    and not message.is_error
                    and message.structured_output
                ):
                    print(message.structured_output)
                elif message.subtype == "error_max_structured_output_retries":
                    print("Could not produce valid output")
                else:
                    print("Run ended with an error or without a structured output")
    except Exception as error:
        print(f"Session ended with an error: {error}")


asyncio.run(main())
```